**Q: I need the same lookup for every person on a team. Doesn't Claude have to make those calls one after another, with a model round trip each time?**

Not with programmatic tool calling (PTC). This Claude API feature lets Claude write code that calls your tools from the code execution environment, and that code can issue many calls in parallel. In the Claude Cookbook's example of November 24, 2025 (beta `advanced-tool-use-2025-11-20`), `claude-sonnet-4-6` wrote Python that built one `get_expenses` call per team member and ran them together:

```python
expense_tasks = [
    get_expenses({'employee_id': member['id'], 'quarter': 'Q3'})
    for member in team_members
]
expenses_results = await asyncio.gather(*expense_tasks)
```

To be callable from code, a tool needs `"code_execution_20250825"` in its `allowed_callers`. Opt in only tools that are safe for programmatic, repeated execution.